**I'm new to background sessions in Claude Code. I ran `claude rm` on one and it printed "kept" and didn't delete anything. Is it broken?**

No, the refusal is deliberate. When the session's Git worktree holds commits that Claude Code can't confirm are saved elsewhere, deleting the worktree would lose them, so `claude rm` keeps the session. The output starts like this:

```text
kept 7c5dcf5d — its worktree is still at “/home/you/project/.claude/worktrees/fix-login”
  2 unpushed commits on “claude/fix-login”: a1b2c3d “Fix login flow” and 1 more. They exist on no remote, so deleting the worktree would lose them.
```

The detail line summarizes the unpushed commits and names their branch. If Claude Code can't summarize them, that line reads `The worktree has unpushed commits`. In agent view, the session's row shows `not removed` with the same reason.